**Q: Users swear they aren't closing the sign-in popup in the Claude add-in for Office, but the error details say `user_canceled`. The popup vanishes right away, or sometimes just loops. What's going on?**

Your users are likely right. The sign-in broker maps any popup close it can't classify to `user_canceled`, so that value in the raw error doesn't prove that someone clicked away. According to the debug command in Anthropic's claude-for-msft-365-install plugin, a popup that closes immediately or loops means the tenant hasn't granted admin consent to the Claude app.

Generate the consent URL with the plugin's `:consent` command:

```
/claude-for-msft-365-install:consent
```

A Global Admin then approves consent through that URL.